On a thread, `workflow_run_id` shows which dynamic workflow run the thread belongs to in Claude Managed Agents (beta). The `session.thread_created` event announcing the thread carries the same value, so a client can group threads by run. Every other thread, and its `session.thread_created`, has `null` there. The field matters most for agents listed in `workflows.predefined_agents`: their run threads show the agent's snapshot in `agent`, just as a roster agent's thread does, leaving `workflow_run_id` as the only difference from a delegated thread.